**Tool use on Google Cloud (Google managed)**

Tool use is a supported feature of Claude Models on Google Cloud (Google managed), the offering that Google operates as part of Agent Platform. The supported tools include the bash tool, browser use tool, computer use tool, memory tool, text editor tool and web search tool. The server-side code execution, web fetch and advisor tools are not supported on this offering.